**Incident review: the logging settings that disappeared after Claude Opus 5.6 was enabled**

*Background.* A team calls `claude-opus-5-6` through Claude Models on Google Cloud (Google managed) in the `global` location. It records prompts and completions with Agent Platform's request-response logging service, which gives neither Google nor Anthropic access to that content.

*What happened.* To turn on data sharing, the setting that lets Anthropic access prompts to Claude Opus 5.6 and its responses, an engineer sent a `setPublisherModelConfig` request with `publisherModelConfig.dataSharingEnabledProvider` set to `ANTHROPIC`. The request had no `updateMask`. Afterward, the model's logging settings were gone.

*Cause.* When `updateMask` is missing from the data sharing request, the request replaces the model's other settings, and logging is one of them.

*Correct requests.*

| Goal | `updateMask` value | What it preserves |
| --- | --- | --- |
| Turn on data sharing | `dataSharingEnabledProvider` | Other settings, such as logging |
| Change logging | `loggingConfig` | Data sharing |

The team restored logging with `updateMask` set to `loggingConfig`, which left data sharing on.

*Why it mattered.* Anthropic recommends keeping at least the last 30 days of logs, both to understand activity and to investigate possible misuse.

*Notes added to the runbook.*

- The data sharing request applies per location. Adding `us` later means sending it again for `us`.
- VPC Service Controls blocks data sharing by default. A project under its protection needs a Google Cloud support case before data sharing is allowed.
- Data handling on this offering is governed by Google Cloud, which also manages rate limits and quotas, handles quota increase requests, and issues the invoice.